A finance team's reporting Skill activates when it should, yet the documents it produces keep arriving badly formatted or with data left out. If the pattern holds across evaluation runs, the owner has two moves: add validation steps, or write the instructions afresh. Among the five dimensions used to evaluate Agent Skills for Claude before deployment, the one this Skill fails is output quality.